**Asked Claude to put a bar chart in my Google Slides deck and nothing happened. Also, some of its other edits aren't showing in the side panel. Bug?**

Both match known limitations of Claude's live editing for Google files, the feature that opens a Google Docs, Sheets, or Slides file in a pane beside the chat. Claude can't add charts to Google Slides, so that request won't be carried out. Separately, the edits that Claude makes to a Slides deck may not appear live in the pane. You can select "Open in Google" on the file card in the chat to view the deck in Google itself.